**Porting a daily report on three chosen employees**

A Claude Enterprise query tracks three employees day by day. On the legacy reports it names them through `user_ids[]`, and it may never mention the bucket size, since `usage_report` and `cost_report` default `bucket_width` to `1d`. In the beta Usage and Cost Analytics API, the employees' tagged `user_...` IDs stay valid but go into `actor_ids[]`. The bucket size keeps its values but is optional there, with whole-range totals when omitted, so daily rows have to be requested under the parameter's new name, `time_bucket_width`.